The end-to-end evaluation in the Claude Cookbook's retrieval augmented generation (RAG) guide (July 2, 2024) runs over a set of 100 questions. In one recorded run, Claude 3 Haiku generated the answers and Claude 3.5 Sonnet judged them against reference answers. Each question took roughly 5 to 6.5 seconds, and the running accuracy stood at 0.6000 after 30 questions. These figures belong to those two older models, so a re-run on current models should be expected to give different absolute values.